A food-truck locator's developer wrote the code that saves a vendor's chat login, then copied it to change that login later and could not see where the saved item's own ID should go. The PHP SDK for Claude Managed Agents (beta) follows a pattern here. Creating a credential in a vault (a store of MCP server logins) names its parent with `vaultID`. Updating one puts the credential's ID first, positionally, and then `vaultID`. Updating a session resource, such as a mounted repository, is shaped the same way: resource ID first, then `sessionID`.

```php
$credential = $client->beta->vaults->credentials->create(
    vaultID: $vault->id,
    displayName: "Vendor's Slack",
    auth: $auth,
);

$client->beta->vaults->credentials->update(
    $credential->id,
    vaultID: $vault->id,
    auth: $newAuth,
);

$client->beta->sessions->resources->update(
    $repoResourceId,
    sessionID: $session->id,
    authorizationToken: 'ghp_your_new_github_token',
);
```

`$auth` and `$newAuth` stand for `mcp_oauth` arrays. In both updates, the item being changed leads and its parent follows by name.